Two checks belong ahead of a rollout that connects agency devices to Claude for Government: whether each device qualifies, and whether the app being distributed is current. A device qualifies when it meets the Claude Desktop system requirements, which cover macOS and Windows devices. The app counts as current for this purpose when the version being deployed is Claude Desktop 3.1623.4 or later.